The scripts in anthropic-sdk-ruby, the Ruby SDK for the Claude API, cover setup, tests and lint. `./scripts/bootstrap` installs the bundle. `./scripts/test` starts the mock API server (`./scripts/mock`, which needs Node) and runs the suite. `./scripts/lint` is exactly what CI runs, so it should be run before pushing.

```sh
./scripts/bootstrap
./scripts/test
./scripts/lint
```

One test file runs alone with `bundle exec rake test TEST=test/anthropic/…_test.rb`, where the `…` stands for the rest of the file's path.